# Design note: keeping URLs and request state out of logs and results in a Claude connector

File transfers between Claude and an MCP server use the experimental `io.modelcontextprotocol/files` extension and pass URLs to your storage, which can be signed. These decisions apply to a TypeScript server on `@modelcontextprotocol/server` 2.4.0 with Express.

**Upload handlers hide unexpected errors.** `firstCall` answers the opening call of an upload and `secondCall` handles the one that follows. Each throws only the protocol errors that Claude is meant to see, for example `-32602`. Any other exception becomes a generic result:

```ts
} catch (error) {
  if (error instanceof ProtocolError) throw error;
  return {
    resultType: "complete",
    isError: true,
    content: [{ type: "text", text: "The tool failed. It might have done part of its work." }]
  };
}
```

The log records the error's type and omits its text, since the text can hold a URL.

**The `/mcp` route has no body parser by default.** Express can log a call that the parser fails to read, `requestState` included, and `express.json()` with default settings rejects calls over 100 KiB. This also rules out `createMcpExpressApp()`, because it adds `express.json()`. The exception is a server that needs a parser for lazy authentication. It uses `express.json({ limit: "4mb" })` plus an Express error handler that doesn't log the request.

**A download URL appears once.** It belongs in its target in `_meta`. Nothing else in the result, such as the text in `content`, may repeat the URL, its query string, a long value from that query string, a token from its path, or a header's value. The result also carries no other signed link to your storage. When it finds a copy, Claude can leave the file out or replace the result with an error.